**I've run pipeline reviews for years and always start by hunting for the opportunities that aren't moving. Can Claude Tag produce that list in our Slack channel?**

Yes. Name the stage you care about and ask for time in stage:

```text
@Claude which deals are stuck in stage 3, and how long has each been there?
```

Claude Tag replies in the thread with the deals stuck at the stage you named, along with how long each one has been there. A deal here is the same thing you call an opportunity, a sales prospect tracked in a CRM like Salesforce or HubSpot. The Slack channel has to have a Go-to-market connection, because that connection pulls the deal records.